**Q: On our self-hosted runner, `claude-code-remote` loads even though it's not in the allowlist. Expected?**

Yes. On a self-hosted runner, the `claude-code-remote` MCP server is one of the servers that skip Claude Code's allowlist check, so it loads without a matching `allowedMcpServers` entry.

There is a limit attached. When no entry matches the server, it loads with only its repository tools. So the absence of an entry doesn't block `claude-code-remote`, but it does narrow which tools the server brings. If the server shows up on your runner with just repository tools, an allowlist with no matching entry is consistent with that.